# Code review: Claude Sonnet 5.5 coding harness settings

The pull request sets up a Claude API agent with an everyday profile at `medium` effort and a deep profile at `max`. It swaps the top-level `effort` value between requests when a task gets hard. Both profiles share this system prompt:

```text
Think less so replies come faster.
Keep working until everything the user asked for is done, and only stop to ask when you can't go on without the user or before a risky step.
```

**Line 1.** Remove it. Telling Claude Sonnet 5.5 to think less doesn't reliably work; lowering effort, the main control on thinking, is the way to do it. Note that at `low` the model thinks briefly and can skip verifying a change.

**Line 2.** This helps the model carry work through without more effort, but it should be paired with a paragraph telling the model to stop and report once work is done and checked, adding nothing unrequested. Sessions at `low` and `medium` will run longer and cost more. The prompt also needs our own rules for risky or irreversible actions.

**Effort swapping.** Each top-level change invalidates the prompt cache. Per-message effort (beta) keeps it. It requires adaptive thinking and returns a 400 error under `between_tools`, the setting without up-front thinking. A change persists until replaced, so add one back afterward: a `low` session goes to `high` before the hard problem and returns to `low` after the answer.

**Deep profile.** Add instructions to stop and report once checks pass, start no extra review or hardening rounds, and launch no reviewer subagents unless the user asked for a review. In coding tests at `max`, such a prompt stopped Claude Sonnet 5.5 from launching reviewer subagents and cut session cost by roughly a third at equal quality. The main agent's own review rounds were reduced, not eliminated.